An SSH session, in the Code tab of Claude Desktop, is a session that runs Claude Code on a remote machine. The machine is one that the user manages. Anthropic's changelog defines it in one sentence: "An SSH session runs Claude Code on a remote machine you manage." The user starts the session from the Claude Desktop app, and Claude Code does its work on the remote machine.